**Am I right that OffDeal is mainly about giving smaller companies the kind of sale process big transactions get?**

Yes, that matches how Anthropic's OffDeal case study describes the result. A year in, it says, businesses that historically couldn't attract investment banking coverage get the same rigor of process from OffDeal that was once reserved for much larger transactions. That process runs from buyer sourcing to deal execution. The AI-native investment bank serves businesses making $1 to $20 million in annual profit, which the case study calls the largest segment of the market by deal count but historically the least served. Archie, the firm's agent built on the Claude Agent SDK, handles work across every phase of a deal.